Kwame is writing a small HTTP wrapper for an internal tool that fetches one of his organization's access rules for outside identities. His function signature lists every header as mandatory, and he wonders which ones callers could skip.

The call he is wrapping is the Claude API's beta Get Federation Rule endpoint, `GET /v1/organizations/federation_rules/{federation_rule_id}`, which retrieves the rule binding an external OIDC identity to Anthropic. It defines two headers, and both are optional:

- `anthropic-version`, a string, sent for example as `anthropic-version: 2026-10-21`.
- `anthropic-beta`, an array of AnthropicBeta values.

So Kwame can type the first as an optional string and the second as an optional list. Authentication is a separate matter and is required. The request must carry an OAuth access token with the `org:admin` scope, sent as `Authorization: Bearer` followed by the token, and an Admin API key is not accepted.